Claude Opus 5 has three model ID forms, depending on the platform. The plain ID `claude-opus-5` applies on the Claude API, Microsoft Foundry, Claude Platform on AWS, and both the Google managed and the Anthropic managed versions of Claude Models on Google Cloud. Amazon Bedrock uses `anthropic.claude-opus-5`. Amazon Bedrock (bedrock-runtime) uses `global.anthropic.claude-opus-5`.